The developer behind a language school's Windows classroom app has four requests from teachers: save lessons as video files on the computer, exchange text messages during class, show spoken words on screen, and split students into small groups. She wants a sample for each before writing her own code. The partner-built Zoom plugin's skill for the Zoom Meeting SDK for Windows lists feature examples that match. LocalRecording covers local MP4 recording, which answers the request to save lessons. ChatDemo shows in-meeting chat functionality. CaptionDemo handles closed captions and live transcription, for putting speech on screen. BreakoutDemo demonstrates breakout room management, for the small groups. If she has not yet joined a meeting from code, the skill names SkeletonDemo, a minimal join-meeting example, as the one to start with.